A web technician for a travel agency notices that the Zoom Virtual Agent comes up fine on some visits and not on others, and the bad visits seem tied to links from other companies' sites. Looking at the page's HTML, she sees that the script tag carries the `defer` attribute.

That attribute is the cause named in the Zoom plugin's Virtual Agent troubleshooting guide, published in Anthropic's knowledge-work-plugins repository. Under "Script Tag Loads Inconsistently", the guide says that `defer` can break execution order in certain third-party-link flows. The claim is limited to those flows and is not a statement that `defer` always fails.

The guide offers two remedies: remove `defer`, or use `async`. Which one fits depends on the page lifecycle, so she considers how the agency's page loads before choosing between the two.